The owner of a language-tutoring app wants two things at once from its Claude API integration: learners should wait less for corrections, and the monthly bill should shrink. The developer has been keeping timings in one spreadsheet and dollar figures in another, which hides any trade between them.

The claude-api skill covers the two goals with sibling workflows: `latency-optimize` for time per completed task and `cost-optimize` for spend. When both matter, they are used together, and every results table carries both a time column and a cost column. In `latency-optimize`, seconds, quality and cost are reported together, and a result that depends on paying more is shown beside what the changes that add no cost achieve alone. Agreeing to start the sibling workflow only starts it; its sign-offs and billed runs still need their own approval.